**I added `--ablation none` to `claude plugin eval` and the Δ column vanished. Did I break the output?**

Nothing is broken. Claude Code's plugin eval summary table changes its columns according to how many arms ran. An arm is a set of runs: the with-arm has your plugin loaded, and the without-arm is the no-plugin baseline. With both, the table shows `WITH`, `W/OUT`, and their difference, `Δ`.

When only one arm runs, as in the command below, the table shows `SCORE` and `PASS%` in place of those three columns:

```bash
claude plugin eval . --case <case-name> --runs 1 --ablation none
```

To see `WITH`, `W/OUT`, and `Δ` again, run `claude plugin eval .` from the plugin root. Plugin evals require Claude Code v2.1.269 or later.